**Can only some of our people be allowed to publish artifacts?**

*I've administered our Enterprise account for a while, and I know the organization-wide switch for artifacts, the web pages Claude Code publishes to claude.ai. All-or-nothing is too coarse for us. Is there anything finer?*

Yes, on Enterprise plans with role-based access control. In claude.ai, go to **Organization settings > Roles**, edit a role, and set its **Artifacts** permission. This scopes artifacts to specific roles, and it works in addition to the **Artifacts** toggle under **Organization settings > Artifacts**, which enables or disables the feature for the whole organization. Repeat the edit for each role whose access you want to set.